**Holding Agent SDK startup until MCP servers connect**

An application built on the Claude Agent SDK may want all of its MCP (Model Context Protocol) servers to get a chance to connect before Claude Code emits the init message. Startup can be made to wait for the entire connection batch by setting `MCP_CONNECTION_NONBLOCKING` to `0`. The delay is bounded at 5 seconds unless `MCP_CONNECT_TIMEOUT_MS` supplies a different number of milliseconds. Success isn't guaranteed within that time, and servers that haven't finished when the cap arrives continue their connection in the background.